**Claude Code shows the ordinary account picker instead of the gateway sign-in**

A developer at a company that runs a Claude apps gateway types `/login` in Claude Code, expects the **Cloud gateway** screen, and gets the usual account picker. The cause is local to that computer: the administrator-deployed managed settings there don't set `forceLoginMethod` or `forceLoginGatewayUrl`. Delivering the organization's managed settings file to the device resolves the problem.